**Forum thread: "My connector says Not approved. Is that the end?"**

*Question.* I asked Anthropic to review my connector so that Claude would offer **Continue with Claude** to people who add it (sign-up from your connector, part of the Signing in with Claude beta). I never got an email, and today I noticed **Not approved** in the Claude Console. Can I try again?

*Accepted answer.* Yes. **Not approved** isn't final, and you can request the review again. To learn the reason, contact Anthropic support.

The silence in your inbox is normal, because Anthropic doesn't email the result. You find it in the **Sign-up with Claude** column of the connector's row, which reads **Test link only**, **In review**, **Live** or **Not approved**.

Before the second request, confirm the usual conditions on the OAuth app that your live server uses:

- Its status is **Active**. An app in **Testing** has to be published for review first.
- **Who can link** reads **Any Claude user**. An app limited to your organization must be opened to other people.
- No other review is open. An earlier connector request counts as one.
- Your login page shows the Claude sign-in button to everyone, since people who sign up through the dialog box need it to sign in again.

Then switch to your organization's default workspace, because the request fails from any other. On the app's **Settings** tab, click **Submit for review** under **Connectors**. The **Submit connectors for review** dialog box takes up to 10 connectors whose servers use that app's client ID.

*Comment.* Some changes and data settings block or cancel a request, so keep that in mind if yours won't go through. The Console might also let you submit connectors along with the app's own review.